**What did Alter Domus build with Claude?**

Two capabilities, according to Anthropic's case study. The first is DomusAI, the company's internal AI assistant, which handles the questions people ask, such as policy, reconciliation and process questions. The second is a document processing engine for the financial documents that arrive at the fund administrator, which classifies items like capital calls and distribution notices and extracts the fields the business needs. Both sit on one governed platform that Alter Domus built on Claude and runs on Amazon Bedrock, so they share a single set of guardrails.